**Q: Did Anthropic ever bring that parallel-threads version of Claude Projects to business plans? When?**

Yes. On November 30, 2026, Anthropic's Claude changelog announced that the new Projects feature had entered beta on Team and Enterprise plans. The entry, titled "Projects is now in beta on Team and Enterprise," describes the new Projects as the place "where Claude runs related work as parallel threads." Anthropic tagged the entry as Beta and filed it under the IT and admins department. The announcement describes a beta on those two plans, available to eligible organizations.